The redesigned Claude projects, announced in beta for Team and Enterprise plans on November 30, 2026, aren't available to every organization. Those excluded include organizations with the HIPAA-ready configuration, zero data retention (Claude Code included), customer-managed encryption keys or some custom data retention settings, as well as organizations whose access comes through a third-party provider such as Amazon Bedrock.